Kofi develops for a media startup that runs on Google Cloud. He wants to pull the history of his agents' scheduled and manual starts, and he has a project and a workspace ID written down but no idea where in the request they belong.

On Google Cloud (Anthropic managed), both go in the URL path. List Deployment Runs, the Managed Agents beta endpoint for that history, is reached through the host `claude.googleapis.com`, with the project, the `global` location and the workspace ahead of `/invoke/v1/deployment_runs`:

```bash
curl https://claude.googleapis.com/v1/projects/$ANTHROPIC_GOOGLE_CLOUD_PROJECT/locations/global/workspaces/$ANTHROPIC_GOOGLE_CLOUD_WORKSPACE_ID/invoke/v1/deployment_runs \
    -H 'anthropic-version: 2026-10-21' \
    -H 'anthropic-beta: managed-agents-2026-04-01' \
    -H "Authorization: Bearer $(gcloud auth application-default print-access-token)"
```

Kofi sets `ANTHROPIC_GOOGLE_CLOUD_PROJECT` and `ANTHROPIC_GOOGLE_CLOUD_WORKSPACE_ID` in his shell. The command above sends no workspace header, unlike the Claude Platform on AWS version of the call.